**Q: Some live Claude Sonnet 5.5 conversations of ours were already edited midway. What happens to them in the move to Claude Sonnet 5.6?**

Sonnet 5.6 checks that nothing before a returned thinking block has changed, including blocks written by Claude Sonnet 5.5 or Claude Haiku 5.5. A running conversation that contains an edit, or needs one, has two routes: finish it on your current model, or drop the failing thinking blocks.

To drop them, send the `thinking-binding-controls-2026-08-01` beta header and use this setting until the conversation ends:

```json
{
  "model": "claude-sonnet-5-6",
  "max_tokens": 16000,
  "thinking": {
    "type": "adaptive",
    "block_binding": { "prefix_mismatch_behavior": "drop_block" }
  },
  "messages": [{ "role": "user", "content": "..." }]
}
```

Treat `"drop_block"` as a stopgap, since dropping blocks can raise output tokens.